A historian runs a small program on his laptop that exposes his scanned archive notes to Claude. When he starts an Advanced research run on a shipping dispute from the 1800s, those notes are never consulted, and he suspects a broken setup.

The cause is a current limit: Advanced research in Claude is not able to invoke tools from local MCP servers. A local MCP (Model Context Protocol) server runs on the user's own machine, while a remote one is hosted and communicates over the internet. Research can invoke tools from connectors, including custom connectors to remote MCP servers. If he hosts his server remotely, Claude connects from Anthropic's cloud, so the server must be reachable over the public internet from Anthropic's IP ranges (unless an Enterprise organization uses an MCP tunnel) and on the standard HTTPS port, 443.